**Skipping repeat tool lookups on an MCP server**

How can a Messages API application keep the beta MCP connector from fetching a remote Model Context Protocol server's tools again? Under `mcp-client-2026-11-21` or `mcp-client-2026-09-15`, a recorded list is available. An ongoing conversation can rely on that record by echoing the earlier assistant message exactly as received and keeping its beta header the same. A developer who prefers explicit control can place the recorded tools in the `tools` field of the `mcp_toolset` for that server. In both cases the list originates in the response's `mcp_tool_listing` block.